You ran a baseline and one rewritten prompt, built the claude-api skill's full eval report, and the header says "1 variant". No error appeared, because the missing variant was dropped silently. The repair is a rename followed by a rebuild of the report. Look at the variant directories for the eval and find the one whose name matches neither accepted form: `baseline` or `v<N>`.